**Q: Brand-new link, first charge bounced with `user_profile_billing_not_authorized`. Do I send the customer through approval again?**

Look at the clock first. In Linked billing, the beta feature that charges Claude API requests to a customer's Claude organization, a new connection can take about 10 seconds to work after the code exchange, the step where your back end trades the callback's code for the connection ID and OAuth tokens. If your first billed request was refused with this code within those 10 seconds, wait for them to pass and send the request again. On `/v1/messages`, the code is in `error.details.error_code`. If the request is still refused after that window, the startup delay doesn't explain it, and you need to troubleshoot `user_profile_billing_not_authorized` as a real problem.